Whichever authorization type produced a Zoom access token, the same request revokes it. The app sends a POST that names the token and carries the header `Authorization: Basic {Base64(ClientID:ClientSecret)}`, and Zoom replies:

```json
{
  "status": "success"
}
```

The request is `POST https://zoom.us/oauth/revoke?token={ACCESS_TOKEN}`, as documented by the zoom-oauth skill of the Zoom plugin in the anthropics/knowledge-work-plugins repository.